**Troubleshooting setup of workload authorization grants on a self-hosted Claude Managed Agents server**

These entries cover operator setup of workload authorization grants (WAG), the beta feature that gets each agent an OAuth access token for a protected MCP server.

**The pre-check log line isn't there.** Before allowing hosts, you list agents through the API and look for that call's `/v1/agents` `request` line in a server's `info`-level log. An absent line, or a status other than `200`, means that the call or the log level needs fixing. Correct it and run the check again.

**The line has a `workspace` field.** Don't continue. On such a server the standard steps can open other hosts. The rules for `config.mcp.allowed_hostnames`, in the documentation inside your release's archive, apply to this case.

**Edits to allowed hostnames in the settings file have no effect.** Look for the environment variable `CMA_MCP__ALLOWED_HOSTNAMES`. Whenever it is set it wins over the file, and an empty value counts as set. Update the variable along with the file.

**You aren't sure the restart worked.** Inspect every server, not just one. Each should log your `mcp.allowed_hostnames` list, the message `workload authorization grants are signed`, and `cma-server listening`. Compare the logged list with the hosts you meant to allow.

**The MCP server may not qualify.** Grants require the streamable HTTP transport and an `https` URL. A query or a `%` in the URL disqualifies it.